# Code Review: A Help Desk Inventory Script for Claude Desktop on 3P

The script under review lists a macOS user's data from Claude Desktop on third-party (3P).

```bash
APP="$HOME/Library/Application Support/Claude-3p"
echo "User: $(cat "$APP/ant-did")"
echo "Code transcripts:"
ls "$APP/claude-code-sessions"
echo "Attachments:"
find "$APP/local-agent-mode-sessions" -type d -name uploads
echo "Current decks:"
ls "$APP/typed-artifacts"
```

**`User:` is the wrong label.** The `ant-did` file contains the random device identifier, so print it as a device ID.

**The transcript listing points at the wrong place.** `claude-code-sessions/` has only the Code session records: working folder, settings, title, and at times a short summary. List `~/.claude/projects/` for the transcripts. That is Claude Code's own store, and it lies outside the application-data directory that `APP` names.

**The attachment search is incomplete and mislabeled.** In a Claude tab session's working directory, `uploads/` has copies of long pasted texts as well as copies of attached files. The script skips `outputs/`, where files created by Claude go, and `audit.jsonl`, the session audit log for one task or Chat conversation. Add both:

```bash
find "$APP/local-agent-mode-sessions" -type d -name outputs
find "$APP/local-agent-mode-sessions" -name audit.jsonl
```

**`Current decks:` understates the folder.** `typed-artifacts/` also holds designs, the comments on designs and decks, and design systems that users added on the computer. It retains files from up to 20 of the newest saves of each design or deck, and in Claude Desktop 20.10192.0 or later of each design system, so content that users removed can show up.

**One folder is missing.** Include `import-bundles/`, which has the unzipped copy of a Claude Desktop export that a user chose to import.